To tell which Zoom OAuth flow a token request belongs to, read its `grant_type` value. A request with `client_credentials` is the Chatbot flow, one with `account_credentials` is Server-to-Server (S2S) OAuth, and one with `authorization_code` is User OAuth. The grant listed as `device_code` belongs to Device Flow, whose token request spells it out in full as shown below. This mapping comes from the OAuth flows guide of the Zoom plugin in Anthropic's knowledge-work-plugins repository.

```javascript
qs.stringify({
  grant_type: 'urn:ietf:params:oauth:grant-type:device_code',
  device_code: device_code
})
```